The `requests:` keyword of `client.messages.batches.create` carries the work of a Message Batch in the Claude API Ruby SDK. It takes an array of hashes, and each hash has two keys. `custom_id` names the request, and `params` holds ordinary message parameters such as `model`, `max_tokens` and `messages`. The call returns a batch object with an `id`.

```ruby
batch = client.messages.batches.create(
  requests: [{
    custom_id: "request-1",
    params: {
      model: :"claude-opus-5-6",
      max_tokens: 16000,
      messages: [{ role: "user", content: "Summarize climate change impacts" }]
    }
  }]
)
```